Claude's VM environment, the way skills are loaded and the patterns by which they execute make up the architecture portion of one on-demand Anthropic session. Live demos in the same session show both custom and pre-built skills at work, with custom workflow automation and document creation among them. That session is the webinar "Agent Skills: Transform Claude from Assistant to Specialized Agent."